Claude Duet, Anthropic's app where Claude works as a proactive agent, shares a plan's usage limits with the rest of Claude. It uses those limits differently than a typical conversation does. Its background checks count toward them, and larger tasks, like building a financial model or a deck, require more model turns and background work.